Kenji is setting up Claude Desktop for a publishing house and wants the settings in version control from day one. His plan is to download the current settings as a starting template, but the very first download comes back "not found".

That is expected for a fresh deployment. A read of the Enterprise Admin Console configuration through the Admin API, at `https://api.anthropic.com/v1/organizations/desktop_config`, returns `404` when no configuration has been saved yet. The same status can also mean a key from another organization, a missing `x-api-key` header, or a malformed key, so he rules those out first.

He can save a configuration in the console and then read it, or make the first write himself. That `POST` sends `config`, `status`, and `group_settings`, with `expected_version` set to `0`. Header values must be actual values, since nothing is stored under those names yet.